A graduate student is browsing apartments near her university and only wants to see what rents look like before committing to anything. She would rather not create yet another login and password just to look around. That is not a barrier with the Zillow plugin for Claude, an add-on listed in the Claude marketplace for searching homes, rentals, neighborhoods and affordability. Its listing states: "No Zillow account required." She can add the plugin from its marketplace page with the "Add to Claude" button and use its rental search, property details and Zestimate value estimates without signing up with Zillow first.